Samuel manages forty web addresses for a regional bakery chain. He wants an agent to maintain only the two used for a seasonal campaign, and he does not want a mistaken instruction to reach the main shop address.

The Porkbun MCP server, the official Porkbun plugin in the Claude marketplace, supports per-key domain and IP allowlists for this purpose. An allowlist names what is permitted. Because the lists apply per key, each API key can have its own permitted domains and its own permitted IP addresses. The listing says these allowlists "let you scope a key to exactly what an agent should touch."

Samuel can give the agent a key whose domain allowlist holds just the two campaign domains, and whose IP allowlist holds the address the agent runs from.